A secret reference in Claude Tag is the id of an entry in a self-hosted Agent Proxy's secrets file, entered in a credential where the secret's value would otherwise go. On the custom connector form, make sure the **Use secret references from your self-hosted agent proxy** checkbox is selected, then enter the id. For a header value, the id goes in the **Secret reference** column. Anthropic stores the reference in place of that value.